The Rust SDK for the Claude API has no tool runner. In other SDKs, the tool runner is a beta helper that runs tools when Claude calls them, handles the request and response cycle, and manages conversation state. Rust code uses the manual tool-use loop instead, so the application handles tool calls, tool results and conversation management itself.